`result.messages` is the value that the `get_prompt` method of a Python MCP (Model Context Protocol) client returns after requesting a prompt from the MCP server. These messages form a conversation, and that conversation is ready to be fed directly into Claude. The requested arguments have already been substituted into it by the server.

```python
async def get_prompt(self, prompt_name, args: dict[str, str]):
    result = await self.session().get_prompt(prompt_name, args)
    return result.messages
```